**Tightening a Claude Cowork draft deck**

The first deck from Claude Cowork is a draft that the user directs with follow-up prompts. One follow-up tightens it. In Claude Academy's example, 14 slides is more than most board slots hold, so the prompt reads: "Cut the deck to ten slides without losing the argument. Fold the engineering velocity detail into the appendix, merge the churn slides, and keep the revenue reconciliation slide intact. Update the speaker notes to match."